**My handler matches `session.status_idle` fine on the Managed Agents event stream, but the same check misses on webhooks. Why would the names not line up?**

Webhook event types in Claude Managed Agents (beta) are a separate list, and some of the names are spelled differently from their stream counterparts. Your case is one of them: the webhook uses `session.status_idled`, while the session event stream uses `session.status_idle`. Match each channel against its own names.

For persisted session events, the type string has the form `{domain}.{action}`. Examples are `user.message`, `agent.tool_use` and `session.status_idle`, where the part before the dot is the domain and the part after it is the action. Event deltas, which appear only on the stream, are the exception to that naming pattern.